**Why a client on a message thread keeps its own copy of the conversation**

Message threads, a beta of the Messages API (header `message-threads-2026-08-12`), move the conversation to the server only temporarily. The API holds a thread in memory under a server-managed encryption key, never puts it in durable storage, and deletes it no more than 1 hour after its last use. The feature is nonetheless not eligible for zero data retention (ZDR), though using it doesn't affect other ZDR eligible features.

An agent that pauses for a long human review must therefore expect to lose its thread. When the API can't continue a thread, the continue request, which sends only new messages and the previous response `id`, returns a 404 error with the `error_code` `thread_not_found`. Recovery is a replay: the client sends the full conversation, new messages included, in a new create request that carries this field:

```json
"thread": {"type": "create"}
```

A replay is possible only if the client still has the material that the thread held. That material is the conversation sent to the model and the `system` and `tools` values from the original create request. The thread also stores a fingerprint of the fixed fields, which the API uses to check later requests.

Idle time isn't the only route to a 404. Threads don't support async tools in some cases. A continue request can return a 404 error when it sends a `tool_result` block with `status: "running"`, or a later block for such a call.

Files need the same care as messages. A thread refers to files and doesn't contain them, so a cleanup job must leave every file that the conversation uses in place while the thread is in use.